# Troubleshooting a browser use executor

These entries apply to applications that handle calls from the Claude API's browser use tool (`browser_toolset_20260801`) themselves. The executor is the code that drives the browser, and members are the toolset's individual tools, such as `left_click`.

## The API rejects the request that carries tool results

Count the `tool_use` blocks in Claude's last turn and compare that with the `tool_result` blocks in your new `user` message. Each call requires its own result, tied to it by `tool_use_id`, and each result should echo the call's `toolset_name`. A single missing answer is enough for rejection. Three mistakes can produce one:

- **Only the first block was handled.** A turn may contain several calls. Iterate through all of `response.content`.
- **An unsupported member was ignored.** When Claude names a member that you never implemented, or one that you disabled, reply to that block with an error result. Skipping it silently leaves a call unanswered.
- **The loop exited at a failure.** Stopping execution is correct, but the remaining blocks still need replies.

## A failed click is followed by typing in the wrong place

The executor kept going after an error. Claude plans a turn's later calls on the assumption that the earlier ones succeed. Report the failed call with `is_error: true` and text describing the problem. Do not run the rest. Give each of them `is_error: true` and this wording:

```
Not executed: an earlier action in this turn failed.
```

## Actions happen out of order

Check whether the calls are being launched concurrently. Browser calls must run sequentially, in the order in which they appear in the response, since each step usually builds on the one before it.